An agent that fixes bugs in a mobile game's codebase runs on a lower-cost Claude model and handles most tickets well. Now and then it reaches a real fork, such as whether to patch a save-file routine or restructure it. The developer's workaround is to stop the run and restart the whole ticket on a more capable model, paying the higher rate even for the easy steps.

The executor-advisor pattern on Claude Platform fits this case. It is one of the two common multimodel strategies, which pair a lower-cost model with a frontier model. The executor model carries out the task and escalates hard decisions to an advisor model. For the game studio, the lower-cost model stays on as executor, and the patch-or-restructure question goes to a frontier model acting as advisor. Most tokens are then billed at the lower rate.